**Case Study: The Language That Lagged in Every Round**

*Hypothetical scenario.* A coding helper built on Claude answers questions in four programming languages, drawing on one long reference file. Its developers tune that file (the artifact) with `/claude-api hillclimb`. They target streaming in one round, error handling in the next and pagination after that. Ruby cases trail the other languages every time, and the test score goes flat.

The obvious reading is that Ruby coverage is thin. To check, the session spawns a new analyzer subagent, isolated just as the per-round analyzer is, and has it read every failing train transcript far enough to name a cause: artifact gap, grader disagreement, harness/infra, structural or variance.

Only two Ruby failures turn out to be artifact gaps. In those transcripts the model hunts for, or guesses at, a fact that it was never given. Writing that fact in is normal loop work, and no other bucket justifies another content round.

The rest are structural, and all three structural signs are present:

- The answers already sit in the file, and the model did not reach them.
- Reviewers have raised the same finding about scattered Ruby notes in several rounds.
- A single dimension, here a language, underperforms no matter which feature the round aimed at. A provider could play the same role in another app.

More Ruby paragraphs would enlarge the material that is going unreached. The team reorganizes instead. Facts repeated in several places are consolidated into one table, the monolith file is split up, and the routing that directs the model to the right part is fixed. The two true gaps return to the ordinary analyze, apply, run cycle.